**`gateway.config` pass-through and its three exceptions**

`gateway.config` forwards the fields beneath it into the proxy configuration file of a Helm-deployed Claude Platform MCP tunnel (research preview). Typical edits are `upstream.allowed_ips`, `log_level` and `upstream.tls`. Three fields break the pattern: `listen_addr`, `tls.cert_file` and `tls.key_file`. Anthropic's chart always sets those itself, so a value placed for them in `gateway.config` has no effect.